**Q: We already have a commercial agreement with Anthropic. Does it lapse for Claude Desktop once we switch inference to another provider?**

It does not. Your existing commercial agreement with Anthropic continues to apply to your use of the Claude Desktop application in third-party (3P) mode, the mode that routes inference through a provider you configure. The one exception is when you and Anthropic have mutually agreed otherwise.

What the switch changes is the inference side. If you configure Microsoft Foundry, for example, that provider bills the inference usage and your agreement with it applies to that usage, while your Anthropic agreement keeps covering use of the desktop application.